**Q: My check after switching Secrets printed two names, the old one and the new one. Fine to move on? It's a Helm install of a Claude Enterprise MCP tunnel.**

Stop there. Continue only when the output holds the new name and no other. The gateway pods receive the connect token through the `TUNNEL_TOKEN` environment variable, and this command prints the Secret that each pod reads it from:

```bash
kubectl -n mcp-tunnel get pods -l app.kubernetes.io/instance=mcp-tunnel,app.kubernetes.io/component=gateway \
  -o jsonpath='{..env[?(@.name=="TUNNEL_TOKEN")].valueFrom.secretKeyRef.name}'
```

Seeing the old name means that a pod still points at the old Secret. Wait until no old pod is left and each new pod is Ready (connected to Anthropic), then run the check again. Replace `mcp-tunnel` if your install uses another install name.